A support bot built on Claude Managed Agents needs a lasting home for its persona and abilities: its system prompt, its model, its skills, its tools and the MCP servers it uses. All of that is saved in one versioned object, and each session (a stateful interaction with the bot) names the object by ID. Because a session needs that ID, the object must be created first. It is the Agent, and `POST /v1/agents` creates it.